Public libraries install a cataloging assistant on whichever cloud they already use. Bulk record imports run for minutes, and the vendor wants one default model that can keep answering librarians during an import at every site.

Async tools on the Messages API provide that: the slow call gets a `tool_result` block with `status: "running"`, and the outcome follows in a later message. Six models support the feature on every platform that offers it: Claude Opus 5.5, Claude Opus 5, Claude Opus 4.8, Claude Sonnet 5.5, Claude Sonnet 5, and Claude Haiku 5.5.

Those platforms are the Claude API, both Claude Models on Google Cloud offerings, Microsoft Foundry (hosted on Anthropic or on Azure), Claude Platform on AWS, Amazon Bedrock, and Amazon Bedrock (bedrock-runtime). Sites on bedrock-runtime must call through InvokeModel, since Converse isn't supported there, and the feature isn't available in AWS GovCloud on bedrock-runtime.